**A self-hosted sandbox can't use S3 for skills or files**

Sessions whose tools run on your own machine find their skills and files in the sandbox only. That limit belongs to the Amazon Bedrock beta of Claude Managed Agents, where skills are folders and none come prebuilt. If you would like to keep skill folders in Amazon S3, or have a new session name files and folders from S3 buckets, the session needs the other sandbox type, the one that runs in your AWS account. That sandbox is Amazon Bedrock AgentCore Runtime.